**The `egress.gateway` block in `cma-values.yaml`**

In self-hosted Claude Managed Agents on Kubernetes, the `egress.gateway` block configures the sandboxes' side of the egress gateway, the `cma-egress` proxy between sandboxes and the internet. It goes with `egress.mode: gateway`. `serviceIP` is the free Service-range address chosen for the gateway. `serverService` and `serverEgressService` are the two names that `kubectl -n cma-server get svc` lists. `apiServerCIDRs` holds the cluster's API endpoint. Leave the file's other `egress` values in place.

```yaml
egress:
  mode: gateway
  gateway:
    serviceIP: 34.118.224.53   # the address that you chose
    serverService: cma-server
    serverEgressService: cma-server-egress
    apiServerCIDRs:
      - 203.0.113.10/32        # the cluster's API endpoint
```